Codes made of a J or a Q followed by four digits, written J#### and Q####, are kept off the final list of claim codes that Claude produces from an encounter's clinical documentation. The exclusion is one of the output rules, alongside listing each code once and putting one code on each line. It comes from the Output step of procedure-coding, a skill in the anthropics/healthcare repository that Anthropic hosts on GitHub.